**Higher price, earlier cutoff**

Base price does not predict how recent a Claude model's knowledge is. Claude Fable 5.2, at $8 / $40 per million tokens, has its most extensive and reliable knowledge through June 2026, the same month as Claude Haiku 5.5. Claude Sonnet 5.6 and Claude Opus 5.6 cost less than Fable 5.2 and extend to October 2026. The specification that records these dates is the reliable knowledge cutoff.